**What's the minimum set of headers for a Claude Managed Agents request if I skip the SDK and use a plain HTTP client?**

You need a credential, a version and a beta opt-in. The credential is your API key, sent either in `x-api-key` or as `Authorization: Bearer <key>`. The version goes in `anthropic-version`, for example `2026-10-21`. Managed Agents endpoints additionally require `anthropic-beta`. For a session or agent call, the full set looks like this:

```
Authorization: Bearer <key>
anthropic-version: 2026-10-21
anthropic-beta: managed-agents-2026-04-01
```

Memory store endpoints are the exception on the last line. They use `agent-memory-2026-07-22` instead, and sending both beta headers to a memory store returns a 400.